**What comes back when reading the Claude Code managed settings configuration**

A successful call to the Claude API's Get Claude Code Managed Settings Configuration endpoint, a beta for Claude Enterprise organizations only, reports how settings are served (`mode`), when the mode last changed (`mode_updated_at`), the precedence of RBAC Groups with settings (`rbac_group_order`) and a version of that order (`rbac_group_order_version`). A fifth field, `type`, identifies the payload with the constant value `claude_code_managed_settings_configuration`. Together these five fields make up the object called `BetaClaudeCodeManagedSettingsConfiguration`.